An operator watching a subtitle-gathering agent presses stop on a transfer that was the wrong language. Nothing broke, so the developer goes looking for a separate way to say "canceled" and considers staying silent instead.

No fourth event is needed. In Claude's browser use tool (`browser_toolset_20260801`), which your own application executes, the `download_failed` entry covers a download that fails and also one that is canceled. Place it in `state_changes` within the `browser_state` block of a successful tool result, reusing the `download_id` you assigned when the transfer began:

```json
{
  "type": "download_failed",
  "download_id": "dl-1",
  "url": "https://example.com/episode-4.srt",
  "error": "Canceled"
}
```

The `error` field is optional. Fill it with the reason if the browser provides one, and omit it otherwise. The API turns the entry into a line of text for Claude that includes `error` when you sent it.